**Q: Claude Approvals check says "Action required" under pending checks. Did something crash?**

That label is how GitHub shows the check while Claude Approvals is waiting for a person. In that state the **Claude Approvals** check sits among GitHub's pending checks, marked **Action required**. The check's title, the text beside its name, tells you what the person has to do. **Waiting on human review from any person (1/2)** calls for an approval from someone with write access, while **Claude's approval still stands; dismiss it** calls for dismissing Claude's review.

Observe mode is the exception to this display. In that mode the check normally ends neutral, which GitHub counts as passing, and its title starts with **(observe mode)**.